Minutes after registering a Google Cloud Storage bucket with Anthropic's Admin API, a developer at a recipe-subscription company spots a typo in the bucket name. No workspace uses the bucket yet, and she wants the right name on file.

She is setting up customer-owned storage, the Enterprise Frontier Safeguards (beta) feature that keeps a workspace's Sealed Safety Data in a bucket in your own cloud account. Her registration created an External Storage, which is Anthropic's record of the bucket, and its `provider_config` holds the project number, bucket name, and region.

While no workspace uses the bucket, the way to change a `provider_config` field is to replace the record. She deletes the External Storage, then registers the bucket again with the corrected `bucket_name`. The following steps use the `id` from the new response. A mistaken `region` or `project_number` is fixed the same way.